**Archive Workspace**

Archive Workspace is the operation in the Claude platform's Workspaces API that archives a workspace. It is a POST request to the workspace's own path with `/archive` appended, and `{workspace_id}` is replaced by the ID of the workspace being archived.

```
POST /v1/organizations/workspaces/{workspace_id}/archive
```

The `/archive` suffix is what separates this call from Update Workspace, which is also a POST but ends at `{workspace_id}`.